# Questions and Answers: Is SPIFFE Federation a Fit for Calling the Claude API?

**Do we have to run SPIRE?**
No. SPIRE is the open-source reference implementation of SPIFFE, the CNCF standard for issuing identity to workloads, and several commercial products issue SPIFFE-conformant identities too. Anthropic's Workload Identity Federation (WIF) works with any SPIFFE implementation that emits OIDC-compatible JWT-SVIDs, which are signed JWTs that carry a workload's identity.

**Our services already hold X.509-SVIDs. Can they present those?**
They cannot. WIF takes JWT-SVIDs only, so any workload that calls the Claude API needs JWT-SVIDs made available to it.

**Some of our jobs run on bare metal. Is this limited to Kubernetes?**
The SPIRE setup applies wherever SPIRE Agent runs, which covers Kubernetes pods, virtual machines and bare-metal hosts.

**One cluster has no SPIRE. Must we install it there?**
That cluster can authenticate with its native projected service-account tokens instead, using WIF with Kubernetes.

**How does Anthropic get our signing keys?**
You choose one of two modes for the federation issuer. With `discovery`, Anthropic reads an OIDC discovery document at a public HTTPS URL, which is subject to Anthropic's constraints on URL fields. With `inline`, you export the JSON Web Key Set (JWKS) and register it directly.

**Who on our team can do the Anthropic-side setup?**
It takes someone with permission to create service accounts, federation issuers and federation rules in the Claude Console for your Anthropic organization.